An on-call engineer, Beatriz, keeps a terminal open on a second monitor just to watch a long-running agent's status messages. She wants those updates to show up in her team's Slack channel instead.

The Claude Agent SDK's `Notification` hook is the place for that. A hook is a callback that runs your code on an agent event, and `Notification` fires on agent status messages. A typical use is sending agent status updates to Slack or PagerDuty. Both the Python and TypeScript SDKs support it.

```python
async def forward_status(input_data, tool_use_id, context):
    print(input_data)  # replace with your own Slack or PagerDuty call
    return {}

options = ClaudeAgentOptions(
    hooks={"Notification": [HookMatcher(hooks=[forward_status])]}
)
```

Without a matcher pattern, the callback runs for every notification. If Beatriz adds a pattern, it is matched against the notification type.